# How to build your own computer use environment

With the Claude API's `computer_toolset_20260801` toolset, Claude requests desktop actions and your application performs them. Anthropic's reference implementation, `computer-use-demo` in the `anthropics/claude-quickstarts` repository on GitHub, contains every component needed to have Claude use a computer. To build your own environment instead, supply four pieces.

1. **Prepare the environment.** Use a virtualized or containerized environment suitable for computer use with Claude.

2. **Implement the actions.** Each action is a member tool that arrives as a `tool_use` block, and each needs the right kind of result. For instance, `cursor_position` comes with no parameters:

   ```json
   {
     "type": "tool_use",
     "id": "toolu_01Ekh3vqB6yTs2mNc4Rw8pLd",
     "name": "cursor_position",
     "toolset_name": "computer",
     "input": {}
   }
   ```

   Answer it with brief text such as `X=512, Y=384`, measured in the pixels of the screenshots you return.

3. **Write the agent loop.** The loop talks to the Claude API and runs the `tool_use` results through your tool implementations. Claude often returns several actions in a turn. For a loop limited to one action per round trip, put `disable_parallel_tool_use` with the value `true` in `tool_choice`, and Claude will send no more than one member `tool_use` block in each turn.

4. **Add an entry point.** An API or a UI has to accept user input and start the loop.

Extra capabilities need no special wiring in the request. The bash tool, the text editor tool and your own custom tool definitions all go in the same `tools` array as the computer use entry.